**Q: For a Zoom backend job with no user involved, I believe I can request a token directly with the account ID and client credentials, with no redirect or auth code. Correct?**

Yes. That is Server-to-Server OAuth, which the Zoom plugin's authentication reference (in Anthropic's knowledge-work-plugins repository) describes as the method for server-side automation without user interaction. The reference obtains the access token with one POST:

```bash
curl -X POST "https://zoom.us/oauth/token?grant_type=account_credentials&account_id={accountId}" \
  -H "Authorization: Basic {base64(clientId:clientSecret)}"
```

Both parameters go in the query string: `grant_type=account_credentials`, and `account_id` with your account ID in place of `{accountId}`. The client ID and client secret travel in the `Authorization: Basic` header, joined by a colon and base64-encoded.